**Code review: switching a self-hosted Claude Managed Agents server to Microsoft Foundry**

The change under review moves `inference.provider` from `anthropic` to `foundry`. It keeps `inference.model_fallback` set to `false`, adds `fast_supported` to the entry for `claude-opus-5-5`, and leaves the agents untouched. Several of those agents pin an inference region with `inference_geo`.

*Comment 1: remove `inference.model_fallback`.* Setting it to `false` restricts replies to the models that agents name, but `anthropic` is the one provider that accepts it, so it has to go before the switch. Behavior stays the same: on `foundry`, a request declined by a safety classifier ends the turn with a refusal.

*Comment 2: drop `fast_supported` from `claude-opus-5-5`.* With that flag on the standard model, every turn fails for agents that request fast mode. Foundry offers fast mode as a separate model, where each request runs fast and is billed above the standard price.

*Comment 3: register the fast model instead.* Deploy `claude-opus-5-5-fast` in Microsoft Foundry, using exactly that name. Then put its ID in the YAML settings file and apply the change:

```yaml
models:
  settings:
    claude-opus-5-5-fast: {}
```

Agents that should run Claude Opus 5.5 in fast mode then use `claude-opus-5-5-fast` as their model and omit `speed` (`Speed` in C# and Go).

*Comment 4: confirm the region before merging.* Region pinning works only on `anthropic`. After the switch, the pinned agents continue to run and continue to display their region, yet the server disregards it and gives no warning. Verify that the Foundry setup runs in the region those agents pin. Also update any code that sends `inference_geo` (`inferenceGeo` in Java and PHP, `InferenceGeo` in C# and Go), since the server refuses requests that set the field on `foundry`.